A `budget_tokens` request, which uses Claude's deprecated extended thinking feature to set a reasoning token budget, is supported per combination of model and platform. This `thinking` value in Python SDK code reads the same whichever model a Messages API call names:

```python
thinking={"type": "enabled", "budget_tokens": 10000}
```

Paired with Claude Mythos Preview, it is listed only for the Claude API. Paired with Claude Opus 4.5, it is available on the Claude API but unlisted for Microsoft Foundry hosted on Azure and for the non-bedrock-runtime Amazon Bedrock.